Owen manages the online catalog for a family tea business with a GoDaddy store. The products are already entered, but the catalog is thin. New photos are waiting to be attached, a gift grouping needs filling, one green tea belongs in several groupings, and the tin sizes lack descriptive details. He asks which parts of this work a chat plugin can reach.

Four tools in the GoDaddy plugin for Claude are for adding to a store catalog:

- `add_store_collection_products`
- `add_store_product_media`
- `add_store_product_to_collections`
- `add_store_variant_attribute_values`

Two of the names involve both products and collections, one concerns product media, and one concerns attribute values for variants. Owen's business is already a GoDaddy customer, and the plugin's listing in the Claude marketplace says that existing customers can manage an existing storefront.